**About $16 and 23 minutes: what that figure covers**

Roughly $16 at list price and 23 minutes is the only recorded cost and time, and it holds for one configuration. Reading agents ran on Claude Haiku 5.5, while both the lead agent and the raw-documents baseline ran on Claude Sonnet 5.5, with thinking at the platform's default. Different models, or different API prices on the day, will change the result. The figure describes the `core` tier of the knowledge-wiki quickstart in anthropics/claude-quickstarts; its `quickstart`, `mini`, `standard` and `full` tiers were not recorded.